Tomás, a freelance developer, is building an assistant for an event agency and wants it to pass budget questions to a dedicated helper. He has written the helper's instructions but does not know what else must be in place.

Subagents in the Claude Agent SDK need three things:

1. Add `"Agent"` to `allowed_tools`, which enables the main agent to invoke subagents.
2. Tell the main agent how to delegate tasks in its system prompt, or more generally in its CLAUDE.md, the file of persistent project instructions.
3. Create a markdown file for each subagent in `.claude/agents/`.

In Python, the first two steps look like this:

```python
ClaudeAgentOptions(
    allowed_tools=["Agent"],
    system_prompt="Delegate financial questions to the financial-analyst subagent. Do not try to answer these questions yourself.",
    setting_sources=["project", "local"],
)
```

The `setting_sources` option controls which filesystem settings load, and `"project"` covers the project's `.claude/` directory.